User profiles in the Claude API represent end customers, one profile each. The code that serves those customers creates a profile by calling `POST /v1/user_profiles`, and the response contains an opaque ID beginning with `uprof_`, for example `uprof_011CZkZCu8hGbp5mYRQgUmz9`. That ID is what identifies the profile from then on. Neither creating a user profile nor using one requires you to hand Anthropic identifying information about the end customer it stands for.